A leftover package directory has to be removed when an npm update or reinstall of Claude Code fails with `npm error code ENOTEMPTY`. Disk space is worth checking next: freeing space if the disk is full and rerunning the install addresses `Native package "<name>" not found in full`. An npm install that still needs completing shows `Error: claude native binary not installed`, and an npm 12 install that needs fixing shows `npm skipped the install script`.